The `(case, rep)` key identifies one repetition of one test case in a Claude app eval, and resume should be idempotent at that key. Restarting the runner after a crash then skips exactly what has already been written. It also never produces a duplicate row for a rep in which the score came from one model call and the transcript from another.